**Q: Starting a fresh project on the Zoom Video SDK for Web. My understanding is that `attachShareView` is now the preferred way to display someone's shared screen, rather than a canvas. True?**

That's right, provided you are on SDK 2.2.10 or later. The screen-share guide in the partner-built Zoom plugin recommends the VideoPlayer-based method and calls the canvas-based `startShareView` legacy. You don't hand `attachShareView` an element to draw on. You pass the sharer's `userId`, it returns a VideoPlayer element, and your app appends that element to a container. Do this when the `active-share-change` event reports the state `'Active'`:

```javascript
client.on('active-share-change', async (payload) => {
  const { state, userId } = payload;

  if (state === 'Active') {
    const element = await stream.attachShareView(userId);
    document.getElementById('share-container').appendChild(element);
  }
});
```

`stream` is the media stream from `client.getMediaStream()`.